One marker is enough to cache a whole list of tool definitions in a Claude API request. Prompt caching stores the prefix that starts at the first tool and ends at the breakpoint, so the breakpoint belongs on whichever tool comes last in `tools`. The marker is the field `"cache_control": {"type": "ephemeral"}`, written at the top level of that tool object. Below, `get_time` is the last tool in the array:

```json
{
  "name": "get_time",
  "description": "Get the current time in a given time zone",
  "input_schema": {
    "type": "object",
    "properties": { "timezone": { "type": "string" } },
    "required": ["timezone"]
  },
  "cache_control": { "type": "ephemeral" }
}
```